`signal_clicked().connect` is the call that ties a button to its handler in the GTKmm example of the partner-built Zoom plugin, which builds a Linux GUI for the Zoom Video SDK. In the `MainWindow` constructor, the Join Session button `m_joinButton` is connected to the member function `on_join_clicked`, which `sigc::mem_fun` binds to the window object:

```cpp
m_joinButton->signal_clicked().connect(
    sigc::mem_fun(*this, &MainWindow::on_join_clicked));
```